**"Technological Complexity" in the Production Lens: is that a rating of how hard a tool is to learn?**

That isn't how Claude Academy's AI Fluency for Creative Work course defines it. Technological Complexity describes how technology acts on production constraints, meaning the Time, Effort and Resources that creative work costs to make. It is one of the two components of the Production Lens, alongside Production Constraints themselves. The subject is the effect a technology has on your costs, and the course stresses that this effect is rarely a plain reduction, because technology tends to rearrange constraints. To examine it for a specific AI tool on a specific project, the course has you map what the tool lowers, raises, shifts and introduces.